**Writing a Claude Code theme file by hand. Which keys are mandatory, and must I define every color?**

None are mandatory, and you don't need every color. A custom theme file in `~/.claude/themes/` has three fields, each optional:

- `name` is a string used as the display label in `/theme`. Without it, the label is the slug, meaning the filename minus `.json`.
- `base` is a string naming the built-in preset the theme starts from, and it defaults to `dark`.
- `overrides` is an object that maps color token names to color values.

Any token you leave out of `overrides` falls through to the base preset. This file changes only the error color and inherits the rest from `dark`:

```json
{
  "base": "dark",
  "overrides": {
    "error": "#ff5555"
  }
}
```